**Q: I set `CLAUDE_CODE_DISABLE_NONESSENTIAL_TRAFFIC=1`, so Claude Code should only talk to our LLM gateway now. Yet I still see calls to `api.anthropic.com`. What did I miss?**

That variable doesn't cover everything. Two kinds of requests remain on, each with its own control.

The WebFetch tool's domain safety check keeps calling `api.anthropic.com`. If your network blocks that host, disable the check separately in settings:

```json
{
  "skipWebFetchPreflight": true
}
```

Claude Code also continues to add the official plugin marketplace the first time you open an interactive terminal session. Stopping that takes the separate control for plugin marketplace requests.